# How to fetch a Claude Code gateway key from a vault (Bash or Zsh)

When Claude Code connects through an LLM gateway (your organization's proxy to the model provider), it can obtain the credential by running a command called an `apiKeyHelper`. Follow these steps if the key lives in a vault, comes from an SSO command, expires on a schedule, or your administrator asked for a helper. Skip them if the key is a fixed string, because an environment variable handles that case.

1. **Write the script.** Any shell command works as long as it prints the current credential to stdout. Save this as `~/bin/get-gateway-key.sh`:

   ```bash
   #!/bin/bash
   vault kv get -field=api_key secret/llm-gateway/claude-code
   ```

2. **Keep the output clean.** The credential must be the only thing printed. Starting with Claude Code v2.1.227, the helper fails if a banner or log line appears next to the key.

3. **Make the script executable.** Claude Code runs the helper through your system shell.

4. **Point Claude Code at it** in `~/.claude/settings.json`:

   ```json
   {
     "apiKeyHelper": "~/bin/get-gateway-key.sh"
   }
   ```

5. **Adjust the cache if needed.** The output is kept for five minutes by default, and Claude Code runs the helper again once that lifetime has passed. `CLAUDE_CODE_API_KEY_HELPER_TTL_MS` changes the lifetime and takes milliseconds, so `CLAUDE_CODE_API_KEY_HELPER_TTL_MS=900000` means 15 minutes.

You don't need to find out which credential header the gateway reads. Claude Code places the helper's value in both `Authorization` and `x-api-key`.